**Troubleshooting failed tool calls in a Python MCP client**

This entry covers `call_tool` in the Python MCP SDK (2.4.0 or higher), as used by the example chatbot client in the Model Context Protocol docs (2026-07-28 version). That client passes tool outcomes to Claude through the Messages API as `tool_result` blocks.

*No exception was raised, but the result has `is_error` set.* The tool ran into a failure of its own. The client sends the outcome to Claude as a failed tool result, which lets Claude correct itself and try again.

*`call_tool` raised `MCPError`.* The call did not go through, for example because the server rejected it or the connection closed. This also returns to Claude as a failed result. The handler records the failure and moves on to the next tool call, leaving the query running:

```python
except MCPError as error:
    final_text.append(f"[{tool_use.name} failed: {error}]")
    tool_results.append(
        {
            "type": "tool_result",
            "tool_use_id": tool_use.id,
            "content": f"Tool call {tool_use.name} failed: {error}",
            "is_error": True,
        }
    )
    continue
```

*The query stopped and an error was printed.* One cause is a result that does not match the tool's output schema. In that case `call_tool` raises a different error, which the `MCPError` handler does not catch. Claude never receives it. The query ends, and the chat loop shows the error to the user:

```python
history_length = len(self.messages)
try:
    response = await self.process_query(query)
    print("\n" + response)
except Exception as e:
    del self.messages[history_length:]
    print(f"\nError: {str(e)}")
```

Because the length was noted before the query began, the deletion removes everything that the failed query added. The session stays open, and the next question does not resend the one that failed.